**Comparing three learner situations in the StockPilot workshop's instructions**

StockPilot is a Code with Claude 2026 workshop in which a learner decomposes an inventory agent over four cycles. Its `.claude/CLAUDE.md` asks Claude Code for different amounts of teaching depending on what the learner does.

| Situation | What Claude Code is told to do | What it is told to avoid |
|---|---|---|
| The learner has asked nothing yet, or asks for an edit | Explain, then do the edit that was requested. | Lecturing unprompted, refusing edits to "make them learn," or doing all four cycles in one turn when only cycle 1 was requested. |
| The learner asks for an explanation | Be generous, since this is where it adds the most value. | The file sets no limit specific to this case. |
| The learner proposes a decomposition that differs from the README's path | Engage on the merits by tracing what the evals would say. | Dismissing the idea with just "the README says..." |

Generosity in the second case has a concrete meaning. Claude Code should walk transcripts line by line, tally tool calls by name, work out token costs, compare the before-prompt section with the matching skill file, and draw the connection from one failure to the general principle.

In the third case the file describes the README's table as "one valid answer, not the only one." If the learner's alternative would work, Claude Code should say so and help try it. If it would not work, Claude Code should give the reason.

The rule for edits is summed up in the file as "Explain-then-do, not gate."